**Glossary for the tool search tool on Claude Platform**

These terms describe the tool search tool, which lets Claude 4.5 and later models find tools on demand.

**Tool catalog.** The tool definitions in the request's `tools` array. To use the feature, the developer sends every definition in this array, together with an entry for a tool search tool such as `tool_search_tool_regex_20251119`.

**Deferred tool.** A tool whose definition sets `defer_loading: true`. It is part of the request, but it does not load into Claude's context up front.

**Non-deferred tool.** A tool without that setting. A request needs at least one, and normally it is the tool search tool itself.

**Initial context.** The tools that Claude sees before any search has happened: the tool search tool plus any non-deferred tools. To get more tools, Claude runs a search.

**`tool_reference` block.** The form in which the API reports a matching tool. One search returns up to 5 of them by default.

**`limit`.** A value that Claude can set in its search input to change how many matches come back.

**Expansion.** The automatic step in which the API turns `tool_reference` blocks into full tool definitions. Claude then picks from the discovered tools and calls them.

**Server-side tool.** A tool that Anthropic runs. Tool search is one: the definitions in the request are searched in memory for each call, and nothing is kept after the response.

**Custom tool search.** A client-side search that the developer implements as an alternative to the server-side tool.

**ZDR.** Zero data retention. The tool search tool is eligible for it, with restrictions that apply to Covered Models.